**Can I add text after "Thinking" without losing Claude Code's spinner animation?**

My mod counts tool calls, and I'd like the number next to the spinner's word while everything else stays as it is.

**Answer:** Yes. To keep Claude Code's own drawing and change one detail, have your `ui.render` hook pass `next` a copy of the event with changed `props`. On the `Spinner` site, `suffix` is the text after the word:

```javascript
let calls = 0 // another hook in the mod increments this

on('ui.render', { component: 'Spinner' }, async ($, e, next) => {
  return next({ ...e, props: { ...e.props, suffix: ' · tool calls: ' + calls + '…' } })
})
```

The spinner keeps its animation and its word. After two calls, it reads:

```text
Thinking · tool calls: 2…
```